A developer building a cooking assistant in Java notices that users stare at a blank screen for several seconds while a long recipe is generated. The app waits for the whole reply from the Claude API before it shows anything, and the spinner she added does little to help.

Streaming fits this problem. The Anthropic Java SDK defines streaming methods that return the response as a stream of "chunks", and each chunk can be processed individually as soon as it arrives. For messages, the call is `client.messages().createStreaming(params)`, and every chunk is a `RawMessageStreamEvent`. Her code can begin handling the recipe on the first chunk, without waiting for the full response.

```java
MessageCreateParams params = MessageCreateParams.builder()
    .maxTokens(1024L)
    .addUserMessage("Give me a recipe for lentil soup")
    .model(Model.CLAUDE_OPUS_5_6)
    .build();

try (StreamResponse<RawMessageStreamEvent> streamResponse = client.messages().createStreaming(params)) {
    streamResponse.stream().forEach(chunk -> IO.println(chunk));
}
```

`IO.println()` is JDK 25 style; on earlier JDKs, use `System.out.println()`.